Rebuilding both MCP tunnel images with a forward proxy's certificate authority (CA), just in case, is the wrong default in Claude Enterprise. Trusting that CA is what allows a TLS-intercepting forward proxy to read tokens. For example, if you want the connect token hidden from the proxy, `tunnel-client` gets no CA. Build only the images called for by your inspection choice, which is either "Exempt the tunnel client" or "Inspect all connections".